Oleksandr, a game developer, keeps Claude Code's terminal focused while he looks at a test device beside his keyboard. He asked to be pinged when the build is done, yet no desktop alert appears unless he first clicks into another window, which he now does as a habit.

The alert comes from Claude Code's `PushNotification` tool. Setting the environment variable `CLAUDE_CODE_DISABLE_NOTIFICATION_PRESENCE_CHECK` to `1` keeps the tool's desktop notification arriving while he is typing in or focused on the terminal. It requires Claude Code v2.1.193 or later.

```bash
export CLAUDE_CODE_DISABLE_NOTIFICATION_PRESENCE_CHECK=1
claude
```

His phone is a different matter. Anthropic's servers can still suppress the tool's mobile push when they detect that he is active, whatever the variable says.